Claude Cowork sorts reconciliation differences by the categories that the user gives it. Stating a classification once in the prompt, for example "timing, rounding, true breaks", is enough for the workbook to come back already sorted that way. In an intercompany reconciliation prompt the wording can be "sort the differences into timing, rounding, and true breaks."